**What are the actual steps in a RAG setup for Claude, start to finish?**

A retrieval-augmented generation (RAG) pipeline for Claude has six steps:

1. Chunk the source text into manageable pieces.
2. Generate an embedding (a list of numbers representing the text) for each chunk.
3. Store the embeddings in a vector database, a database built for comparing and searching such lists.
4. Embed the user's query.
5. Find the stored embeddings most similar to the query embedding.
6. Build a final prompt for Claude that combines the question with the retrieved chunk.

With these steps in place, Claude can answer questions from your specific documents rather than only from its general training knowledge.